The `Resource` element of an IAM statement must be `"*"` when the statement covers `CreateWorkspace` or `ListWorkspaces` on Claude Platform on AWS. Both operations are scoped to the account, not to one workspace. A workspace ARN such as `arn:aws:aws-external-anthropic:us-west-2:123456789012:workspace/wrkspc_01AbCdEf23GhIj` has no effect when it is written as the resource for either action, even though the same ARN correctly narrows an action like `CreateInference` to that workspace.